**`GET /api/search` in Grafana**

`GET /api/search` is Grafana's search endpoint, and the grafana-api skill reference in Anthropic's claude-tag-plugins repository lists its parameters. They are `query`, `type`, `tag`, `folderUIDs`, `starred`, `dashboardUIDs`, `limit`, `page` and `sort`. The `type` value is `dash-db` or `dash-folder`, both `tag` and `folderUIDs` are repeatable, `limit` is at most 5000, and `sort` is `alpha-asc` or `alpha-desc`. A companion endpoint, `GET /api/search/sorting`, lists the available sort options.